A cost-focused subagent tool description tells Claude Fable 5.2 in more detail what a subagent costs in the developer's harness, which reduces over-delegation. In Anthropic's testing at `high` effort, the longer description built around cost brought the number of subagents down by roughly half relative to a shorter version. Because results depend on the harness, the developer should test the change on their own tasks.